**I've never touched MongoDB, and I'm worried the Claude and MongoDB RAG notebook assumes a database that's already set up. What does it walk me through?**

It starts from the beginning. The Claude Cookbook tutorial "How to build a RAG system using Claude and MongoDB" (March 6, 2024) has three stated areas. First comes the development environment, from installing the Python libraries to configuring a MongoDB database. Second is data handling, which includes creating vector search indexes and preparing data for ingestion and for query processing. Third, it shows how to use Claude models inside the retrieval-augmented generation (RAG) system to produce precise responses based on context retrieved from the database. Database configuration is therefore part of the walkthrough.